Newcomers to the Zoom REST API have a suggested order of study. Base URLs, regional URLs, the `me` keyword, ID vs UUID and time formats come first, in API Architecture. OAuth setup for S2S (Server-to-Server), User, PKCE and Device Code follows in Authentication Flows. Meeting URLs vs Meeting SDK then warns against mixing `join_url` with the Meeting SDK, and Meeting Lifecycle covers Create → Update → Start → End → Delete with webhooks. Plan tiers, per-user limits and retry patterns come last, in Rate Limiting Strategy. This path is laid out by the Zoom plugin's `build-zoom-rest-api-app` skill.